**Header and retry rules in anthropic-sdk-rust**

CLAUDE.md, the contributor guide of Anthropic's anthropic-sdk-rust repository, separates two kinds of header. One that holds a list is appended to and de-duplicated, not overwritten. One that holds a single value is replaced, so that it is never sent twice. The guide also covers retry loops in helpers, which are hand-written public code built on the generated client. Such a loop follows the client's rules: 408, 409, 429 and 5xx are retryable, delays have jitter, and delays are capped.